**Q: I came across an "Equity Research Tear Sheet" in the S&P Global plugin in anthropics/financial-services. What is it supposed to be, and who reads it?**

It is one of the audience types supported by the tear-sheet skill in the S&P Global partner-built plugin, and the skill's `equity-research.md` reference file defines it. The file describes "a dense snapshot for buy-side or sell-side analysts evaluating an investment." Four things get the emphasis: valuation, forward estimates, the company's financial trajectory, and analyst consensus. The file also states the purpose of the content plainly: "Everything supports or challenges an investment thesis." The plugin's README warns that generated outputs and data are not guaranteed to be correct and should always be verified.